# The `crm-autopilot` Deal Cleanup Checklist

Anthropic's small-business plugin, published in the anthropics/knowledge-work-plugins repository on GitHub, includes a skill named `crm-autopilot`. One of its reference files is a cleanup checklist for deals stored in a customer relationship management (CRM) system. The cleanup runs when the user says "clean up HubSpot," "clean up Salesforce," or "is this deal up to date," and the request is scoped to a specific deal.

Seven items make up the checklist:

1. Last activity date
2. Next step
3. Deal stage
4. Close date
5. Amount
6. Associated contacts
7. Notes hygiene

The skill instructs Claude to work through all seven, gather the findings into a review list, and write to the CRM only what the user has approved.

Deal stage is a flag-only item. Claude is told to look for signs that a deal has moved, such as a proposal sent, a contract signed, or a loss to a competitor. The evidence can be explicit wording in email or meeting notes, like "we're moving forward," "we signed," or "we went with [competitor]," or it can be a change in meeting cadence. The instruction is to surface that evidence and leave the decision to the user, never changing HubSpot's `dealstage` field automatically.

Findings are delivered as a numbered list. Each entry states what was flagged, cites the evidence as an email subject and date or a meeting title and date, and gives the proposed action, which reads "flag only" for a stage change. Claude is then to ask for approval, which the user can give item by item or in bulk.